Devendra maintains a chat app for a small architecture firm. Users mistype project file names, and once they get a name right, they still copy the file's text into the message box. He wants suggestions to appear as people type, and he wants the chosen file's content to travel with the question.

Both needs map to resources in the Model Context Protocol (MCP). A resource is the server primitive that application code controls: the app decides when to fetch the data and what to do with it.

There are two uses here. First, the app fetches data to populate autocomplete options in the UI, such as the list of file names. Second, the app retrieves content to augment a prompt with additional context, such as the text of the selected file. Devendra's code triggers both fetches.